Over eight million residents are served by the property management customers of one medium-sized North American real estate software company. To help those customers spend less time on routine communication while maintaining secure, professional service, the company runs AI-assisted responses and task automation on Claude in Amazon Bedrock. According to Anthropic's case study, those features span Realm-X, a generative AI solution embedded in the company's platform. The company is AppFolio.